Find Your Great's connector for Claude includes tools named for evaluations and scores: `get_evaluation_detail`, `get_score_history` and `get_member_scores`. Others are named for members, teams and plans: `get_member_detail`, `get_member_impact_chain`, `get_team_detail`, `get_team_goal_detail` and `get_plan_detail`. Its Claude marketplace listing also names `get_great_detail`, `get_value_barrier_detail` and `get_company_research`, and states that every tool is read-only and scoped to the account that authorized the connection.